Categories, thresholds, memo format and AI tool config are what gets extracted when the corporate-legal plugin from Anthropic's claude-for-legal repository is set up. The seed documents used in that setup are a diligence request list and a single earlier issues memo. Questions about role and integrations, known as Part 0, are asked before any of the modules for individual practice areas. This sequence is laid out in the plugin's cold-start-interview skill.